A dropdown labeled "App" needs its options filled in for a marketing cooperative's browser of on-device Claude conversations. In the Compliance API (Claude Enterprise only), these are local sessions: sessions run on users' machines while signed in with a Claude Enterprise account. The `product_surface` field names the product:

- `cowork`: Cowork in Claude Desktop
- `claude_code`: Claude Code in the terminal, Claude Desktop or an IDE extension
- `claude_science`: the Claude Science desktop app
- `claude_in_chrome`: Claude in Chrome's classic side panel and scheduled shortcuts
- Values starting with `office_agents`: Claude for Microsoft 365 (Excel, PowerPoint, Word, Outlook) and the add-ins for Google Docs, Google Sheets and Google Slides

Coverage is stable for Cowork, Claude Code and Claude for Microsoft 365, and in beta for the rest. Organizations with HIPAA readiness enabled get only Cowork and Claude Code sessions.